`group_by[]=rbac_group_id` on `GET /v1/organizations/analytics/usage_report`, the legacy Claude API usage report for Claude Enterprise organizations (scope `read:analytics`), breaks usage out by RBAC group (team) with any-membership semantics. A user in several groups contributes their full usage to each group's row, so the named-group rows overlap and their sum can exceed the org total. Running the same query without `group_by[]` gives the true org total.

```bash
curl -G https://api.anthropic.com/v1/organizations/analytics/usage_report \
    -H 'anthropic-version: 2026-10-21' \
    -H "Authorization: Bearer $ANTHROPIC_API_KEY" \
    -d 'starting_at=2026-09-01T00:00:00Z' \
    -d 'group_by[]=rbac_group_id'
```